**I'm writing a runbook that follows our Linked billing app from creation to maintenance. Anthropic invoices us and we buy no prepaid credits. Which stages does that affect?**

That arrangement is invoiced billing, and it leaves the first stage alone: the app starts in testing, with the usual test user and spend cap rules. Adjust three later parts of your runbook:

* **Publishing:** Click **Publish app**, then **Publish app** in the dialog box. Anthropic does no review, and the app is live at once.
* **Prerequisites:** Domain proof, a homepage and the redirect URI rule all drop out. Client authentication must still be set up first.
* **Live edits:** Clicking **Save changes**, or uploading or removing a logo, saves the change with no domain check, confirmation or review.

Claude Platform OAuth, including Linked billing, is in beta.